Governing Claude Cowork in an organization involves questions of access, spending, and instructions, and the Help Center has an article for each control involved. To restrict access, a rollout team reads about IP allowlisting. For spending by group, the topic is group spend limits. Two further articles explain how to enforce tenant restrictions and how to set organization instructions.